The last verified checkpoint is the piece of state that a verifier of the Access Transparency transparency log (beta) has to store durably. A checkpoint is a signed statement from Anthropic that commits to every log entry so far. With the saved copy, the claim "the log is consistent today" becomes "the log has been consistent since you started watching." Arrange durable storage for it before you begin. Schedule verification at least once a day; running it every hour is reasonable.